**Q: Our repo enables a formatter plugin for the whole team in Claude Code, and it keeps getting in my way. Can I turn it off just for me without changing it for everyone else?**

Yes. Disable it at local scope from your shell:

```bash
claude plugin disable formatter --scope local
```

The plugin is declared at project scope, not local, but local takes precedence over project. When you pass a `--scope` where the plugin isn't declared and that scope outranks the declaring one, Claude Code writes an override at the scope you passed. The project-enabled plugin is then off for you alone. `claude plugin enable` follows the same override rule. Include `--scope local` explicitly, since omitting it uses the first scope that already mentions the plugin.